Session limits are one of the security considerations in the customer support co-browsing guide of the partner-built Zoom plugin (anthropics/knowledge-work-plugins), which covers agents viewing customers' browsers through Zoom Cobrowse. The guide lists four: a maximum of 5 agents per customer session, tokens that expire after 2 hours, an automatic end to a session after 10 minutes of inactivity, and HTTPS required for all connections.